A paralegal can see the phrase she wants changed on screen as one unbroken sentence, and she is curious how an agent finds it inside the Word file, where the text may be stored in pieces. The docx skill in the resume-generator demo of anthropics/claude-agent-sdk-demos handles each batch of tracked changes in two parts.

First, Claude maps text to XML. It greps (searches) `word/document.xml`, the file holding the main document contents, to verify how the text is split across `<w:r>` elements, known as runs.

Second, Claude creates and runs a script. The script uses `get_node` to find the nodes, implements the changes, and then calls `doc.save()`. These belong to the Document library, a Python library for OOXML manipulation, and the patterns for using it are in the "Document Library" section of `ooxml.md`. Both parts repeat for every batch of related changes.